A software architect's company sells dozens of separate applications, and she is asked whether one AI system could operate all of them on a customer's behalf. Thomson Reuters took that route. CTO Joel Hron and his team set out to teach an agent to use all the tools the company used to offer as standalone software, treating agents as a new way to deliver existing products and not as a smarter chatbot. According to Anthropic's July 8, 2026 article, a single agent now has access to hundreds of company tools simultaneously. The shift changed how Thomson Reuters evaluates models. "Our big test for Claude is to really assess how good it is at making plans and using these tools effectively and correctly," Hron said. Planning and correct tool use are therefore what the company assesses most closely in Claude.